Duplicate actions in a Zoom Meeting SDK Web app are avoided by keeping callback, promise and event handlers idempotent, so that a repeated call does not repeat the effect. The app should also treat reconnects and waiting-room transitions as cases to handle explicitly, and tie each meeting or session state change to a participant's identity and role. These three practices make up the event/state handling check in the Zoom plugin for Claude's Meeting SDK Web 5-Minute Preflight Runbook.